A ticketing startup's developer gets two complaints from a Claude Enterprise dry run of her plugin collection and has time to fix only one before the demo. This excerpt comes from the Plugins API's marketplace validation report:

```json
{
  "valid": false,
  "plugin_errors": [
    {
      "name": "deploy-helper",
      "error": "The plugin has a top-level bin/ directory.",
      "error_code": "marketplace_sync_bin_directory_not_allowed"
    }
  ],
  "plugin_warnings": [
    {
      "name": "release-notes",
      "warnings": [
        {
          "message": "plugin.json has unrecognized top-level keys: owners",
          "error_code": "marketplace_sync_plugin_unrecognized_keys"
        }
      ]
    }
  ]
}
```

The `bin/` directory comes first. Each `{name, error, error_code}` entry in `plugin_errors` is a plugin that a synchronization would skip, and a single entry makes `valid` false. Items in `plugin_warnings` leave `valid` alone, so the stray `owners` key in `plugin.json` can wait. Once `deploy-helper` is fixed, a well-formed `marketplace.json` and an empty `plugin_errors` give `valid: true` with the warning still listed.